**Requests open for about 20 minutes, then `502` or `504`, on Claude apps gateway**

If the proxy for Claude apps gateway records one or two requests of around 20 minutes each and then `502` or `504` errors, and the upstream is `provider: anthropic`, look for a turn with a long thinking pause. Only keepalive pings followed the stream's first response event, so Claude Code dropped the stream and sent the request again in non-streaming form. Those replies outlasted either the proxy's timeout or the gateway's `timeouts.upstream_ttfb_ms` wait. The setting to increase for developers is `CLAUDE_STREAM_IDLE_TIMEOUT_MS`.